A frontend engineer new to the rotation has a change ready to merge. She also heard about trouble with the checkout service last week and wants to understand the rules behind the bot.

`ONBOARD.md` in Anthropic's oncall-kit suggests questions to put to the Claude on-call agent in the channel:

```
@Claude what's the state of things — safe to merge?
@Claude what happened with <service> last week?
@Claude why did you page me last night?
@Claude what can you access from this channel?
```

She replaces `<service>` with the service's name. For more depth, the guide points to three files. `README.md` explains how and why the setup was built, `ONCALL.md` holds the policy on thresholds, routing and escalation, and `lessons.md` collects everything learned, newest first.